The "API primer for Claude ingestion" is a concise guide to the Claude API. Its intended reader is Claude itself: the guide is meant for ingestion by the model, meaning that Claude takes it in as input. The primer is located at https://platform.claude.com/docs/en/claude_api_primer and belongs to the Claude Platform resources for AI ingestion.